A tester named Diego is writing checks for a museum's Android app that runs live video tours. He has one case where the visitor taps the exit button and another where the connection drops, and he wonders whether the app should tidy up in both.

It should, according to the Zoom plugin for Claude. The last step of the plugin's Android Lifecycle Workflow for the Zoom Video SDK reads: "On leave/disconnect, unsubscribe listeners and release resources." The instruction names both leaving and disconnecting, so the same two actions apply to each of Diego's cases. Listeners are the app's subscriptions to events, which the workflow sets up earlier when the app initializes the SDK and registers core listeners.

Diego writes both tests to confirm that listeners are unsubscribed and resources are released. The page's flowchart ends the same way, with "Leave session" followed by "Cleanup listeners and media".